# Code review: summarizing GitHub access from a profile creation activity

This Python function reads one `github_access` entry of a `ccr_agent_proxy_profile_created` activity from the Compliance API feed (`GET /v1/compliance/activities`). The entry describes the GitHub repositories that a Claude Code agent proxy profile, a reusable bundle of access policy, can reach.

```python
def summarize(entry):
    if entry["access_mode"] != "list":
        return {"repos": [], "total": 0}
    return {"repos": entry["repos"], "total": len(entry["repos"])}
```

**"Not list" is treated as no access.** `access_mode` has three values. Only "none" means no access. "all" is a legacy value from policies created before per-repository grants were required. It can no longer be assigned, but reporting it as zero repositories is wrong.

**Names are used as identity.** The owner/name strings in `repos` are display-only labels resolved when the event was recorded. They may lag a rename, and a repository with no available name shows up as its numeric ID. Access is enforced against `repo_ids`, which follow the same order as `repos`.

**The total can be too low.** `repos` and `repo_ids` stop at 100 entries. `repo_count` is the full read-write total, and `repos_truncated` reports omissions.

**Read-only repositories are missed.** In "list" mode the profile can also read those in `read_only_repo_ids` (at most 100 IDs), which are excluded from `repos`, `repo_ids` and `repo_count`. Their full number is `read_only_repo_count`, which is left out when there are none.

```python
def summarize(entry):
    return {
        "mode": entry["access_mode"],
        "read_write_ids": entry.get("repo_ids", []),
        "read_write_total": entry["repo_count"],
        "truncated": entry["repos_truncated"],
        "read_only_ids": entry.get("read_only_repo_ids", []),
        "read_only_total": entry.get("read_only_repo_count") or 0,
    }
```